An OAuth client-credentials grant run from inside a Claude Managed Agents (beta) sandbox hands the real session token to the sandbox in readable form, even though the secret that bought it stayed hidden. Running the exchange in your own code and saving the token it yields to the vault avoids that exposure. The gap exists because `environment_variable` vault credentials swap a placeholder for the secret on outbound traffic alone, so tokens that come back are not redacted.